**Show Logs** is the start of the name of a menu item in the Claude Desktop app, found under **Help > Troubleshooting**. Selecting it saves the app's logs as a zip file, which is useful because a problem report should include relevant logs. The logs can include file paths and other details from your environment, so review any excerpts before you post them to a public issue.